**Q: My lead agent asked for a big batch of helpers and only some started. Did the rest get queued? I'm running the Claude Cookbook notebook on multi-agent teams under latency pressure.**

They weren't queued; they were simply not spawned. The `create_subagents` handler in that Python notebook (September 18, 2026) allows at most `MAX_HELPERS` helpers running at once. Only unfinished helpers count against the cap, so a finished helper frees its slot:

```python
free = MAX_HELPERS - sum(not t.done() for t in helpers.values())
```

Briefs beyond the free slots are skipped, and the tool result tells the lead how many, after the `spawned:` list:

```python
held = len(briefs) - len(spawned)
note = f" ({held} not spawned: at most {MAX_HELPERS} helpers at once)" if held else ""
return f"spawned: {spawned}{note}"
```